"Claude Code", "Claude Code Agent", "Claude Cowork" and "Claude Cowork Agent" are four names that partners cannot use for a product built on Claude Managed Agents (beta). Anthropic's branding guidelines list all of them as not allowed. A partner that wants to reference Claude has permitted alternatives, including "Claude Agent", which is the preferred choice for dropdown menus.